Claude Sonnet 3.5 came in two versions, `claude-3-5-sonnet-20241022` and `claude-3-5-sonnet-20240620`, and both were retired on Oct 28, 2025. Claude Sonnet 3 (`claude-3-sonnet-20240229`), Claude 2.1 (`claude-2.1`) and Claude 2.0 (`claude-2.0`) were retired on Jul 21, 2025. These models are no longer available on the Claude API, Claude Platform on AWS, Claude Models on Google Cloud (Anthropic managed) or Microsoft Foundry.